Deciding whether to list a property as a short-term or long-term rental calls for both current market facts and a model to weigh them. The Claude app can deliver the two together. Claude searches online for rental rates, occupancy trends and local regulations, and feeds what it finds into a spreadsheet with multiple sheets, where formulas recalculate whenever an input is altered. The resulting financial tool reflects the market right now, and it is an example of Claude's file creation feature.